Suppose a Go service has created a Claude Managed Agents session and needs that session's agent messages, tool uses and status changes pushed to it over server-sent events (SSE). Two lines set this up in the beta part of the Anthropic Go SDK: one opens the stream for the session ID, and one defers closing it.

```go
stream := client.Beta.Sessions.Events.StreamEvents(ctx, session.ID, anthropic.BetaSessionEventStreamParams{})
defer stream.Close()
```

The method doing the work is `client.Beta.Sessions.Events.StreamEvents`, and its parameter struct is `anthropic.BetaSessionEventStreamParams`. Anything the session emitted before this call is not part of what the stream delivers.